A seventh-grade teacher has a dense article to teach and considers rewriting it with shorter sentences for his below-level group, which includes a student new to English.

Rule R6 in the ELA reference of Anthropic's `k12-lesson-differentiation` skill rules out the rewrite. A "below-level version" of a reading text, made by simplifying sentences or reducing length, is not to be created, because the text should stay the same across tiers while only supports differ. If the text is truly inaccessible, for example due to a student's language status, that is flagged in the teacher plan as a separate ELD consideration and not handled as a standard differentiation tier.

Writing follows a parallel rule. All tiers use the same prompt by default. The number of required examples or the structural support may vary, but the task must not. He keeps the article and, if the newcomer truly cannot access it, adds the flag.